The `breakdown-diagnosis` skill in Claude for Manufacturing lists where each input comes from. The asset record arrives through the CMMS (maintenance system) connector or else the asset register export, and maintenance history through that connector or else the maintenance export. The current PM (preventive maintenance) plan is listed with the CMMS connector only. The sensor window is a CSV historian export to Microsoft 365, scheduled or on-demand. The manufacturer's manual is a PDF in the M365 document library. Production context, meaning what was running, comes from `data-consolidate` output or a direct MES export.